**Q: We mostly sell software, so we're usually the vendor. Will the Commercial Counsel plugin figure that out when it reviews a deal?**

Don't count on it; tell it. The Commercial Counsel plugin in Anthropic's claude-for-legal repository assumes you are the customer in most reviews. When you are the vendor, flag that, and the review flips the playbook polarity so it reads the contract from the selling side. The side matters because, as the plugin's README explains, it flips nearly every playbook position, including liability caps, indemnity direction, termination rights and IP ownership. During setup you can also choose to build a sales-side playbook, a purchasing-side playbook, or both.